While building a typed client for his accounting firm's automation tools, Daniel reaches the call that looks up one strand of an agent session. He has been labelling the result "session info" in his code, and a reviewer asks what the thing actually is.

The call is Get Session Thread, a beta endpoint of the Claude API for Managed Agents, at `GET /v1/sessions/{session_id}/threads/{thread_id}`. What comes back is a `BetaManagedAgentsSessionThread` object. That object represents an execution thread within a `session`, not the session as a whole: a session has one primary thread plus zero or more child threads, and the object describes one of them.

Daniel renames his return type to match `BetaManagedAgentsSessionThread`. The example response carries `"type": "session_thread"`, along with the thread's own `id` and the `session_id` it belongs to.